Time savings of 5-10x over manual alert triage are what Anthropic reported after measuring 30 days of usage of an internal security tool. Claude Sonnet and Opus models produced those results, as Anthropic noted alongside the number. The tool in question is Claude Looks Up Evidence, known as CLUE, which Anthropic's Detection Platform Engineering team created to detect threats and respond to them.